**Clearing an Admin Center cache without losing user data**

Administrators sometimes issue a new add-in ID to clear an Admin Center cache, or raise the version number in the manifest. Users keep their conversations, uploaded skills, and other stored data through either change. The embedded browser in Office ties storage to the web address and disregards ID and version, so Claude for M365 continues to use its existing store on each device.